On his first day owning the Claude integration at a car-wash subscription app, a developer wants a ten-line script that shows what throughput the organization is allowed.

The Rate Limits API provides it. This Python SDK script lists the organization's limits:

```python
client = anthropic.Anthropic()

rate_limits = client.organization.rate_limits.list()

# Automatically fetches more pages as needed.
for entry in rate_limits:
    models = f" ({', '.join(entry.models)})" if entry.models else ""
    print(f"{entry.group.type}{models}")
    for limit in entry.limits:
        print(f"  {limit.type}: {limit.value}")
```

`anthropic.Anthropic()` takes the Admin API key from `ANTHROPIC_API_KEY`, as the CLI does. The loop paginates by itself. Each entry is one rate limit group, printed as `entry.group.type` followed by its model names. The `if entry.models else ""` guard matters because `models` is `null` for groups that aren't model groups. The inner loop prints each limiter's `limit.type` and its configured `limit.value`.